Recording & Transcription and Recording Download Pipeline are two use cases listed by `zoom-general`, the cross-product reference skill of the partner-built Zoom plugin in Anthropic's knowledge-work-plugins repository. The first downloads Zoom recordings and gets transcripts. The second auto-downloads recordings to your own storage, such as S3 or GCS. Both are mapped to the same pair of plugin skills, `zoom-webhooks` and `zoom-rest-api`.